**So this is odd. A colleague saved an edit to a project file this morning and has it open right now, but the file ID I stored on Monday gives me a 404 from the Claude Compliance API. Who's wrong?**

Neither of you, if the file is in the new projects experience. For those files, a Compliance API request that uses an ID from before the file's most recent save usually returns 404 even though the file remains. Your Monday ID predates this morning's save, which fits the pattern. The general rule that a 404 on a previously known ID means the content is gone is unreliable for these files, so don't record the file as deleted on the strength of that response.